For SQL queries, data exploration, visualization, dashboards and insight generation with Claude, Anthropic publishes a plugin whose README describes it as working with any data warehouse, any SQL dialect and any analytics stack. Its primary home is Cowork, the agentic desktop application from Anthropic, and Claude Code can run it as well. This is the Data Analyst plugin, which carries the name `data` in the anthropics/knowledge-work-plugins repository on GitHub.